**We already use Cowork. What would a plugin let me control that I can't express just by setting a goal?**

A Cowork plugin lets you give Claude four kinds of direction. You can describe how you like work done, name the tools and data that Claude should pull from, explain how critical workflows should be handled, and choose which slash commands to expose. Anthropic presents this as a step beyond the basic Cowork pattern, in which you set a goal and Claude returns finished work. The payoff, according to Anthropic, is that your team gets better outcomes and more consistent ones.